Two jobs stand between Claude's decision to act and a change on a sandboxed desktop under the computer use tool. Something has to pass the action along and afterward bring back what happened, such as a screenshot or the output of a command; the program doing this is the agent loop. Something else has to make a high-level request like "take screenshot" really happen in the virtual environment. The integration code responsible for that translation is known as the tool implementations.